Editors at a news agency finish the browser login, but Claude Desktop refuses to complete it. The agency's login flow ends on a different hostname from the one where it starts, and the desktop support analyst suspects that hop.

The login authenticates users to a bootstrap server, an HTTPS endpoint that returns per-user Claude Desktop configuration. The `bootstrapOidc` object has a field for this case: `additionalRedirectReferrerHosts`, a string of space-separated hostnames also accepted as the referrer of the sign-in callback, besides the authorization URL's host. If the app rejects the callback because of its referrer, the app log names the rejected host. The analyst reads the log and adds that hostname:

```json
{"clientId":"YOUR_CLIENT_ID","issuer":"https://idp.example.com","scopes":"YOUR_SCOPES","additionalRedirectReferrerHosts":"sso.example.com mfa.example.com"}
```

In an MDM profile, the object must be one JSON string.